**Analyst's note: what an event proves, and what silence proves**

Someone reviewing a Compliance API Activity Feed needs to interpret both the `anthropic_access` activities that are present and the ones that are absent. These activities come from Access Transparency, which, when enabled, builds an audit record of human access to an organization's data by Anthropic personnel.

*Reading an event.* An `anthropic_access` activity means that an Anthropic employee viewed retained covered content. One is written for each view, because the internal Anthropic tooling that can reach covered content is instrumented to emit an event every time. The purpose is bounded in advance: access happens for safety review or incident response and for nothing else, always under a published reason code.

*Reading an absence.* Silence is informative only for data inside the feature's scope. Two gaps deserve attention before any conclusion is drawn.

- Scope follows zero data retention (ZDR). An API, feature or product that ZDR leaves out is left out here as well, including the Files API, Anthropic-hosted stateful applications and the Message Batches API. A team that runs a nightly job on the Message Batches API can infer nothing about that job from a quiet feed.
- Storage location matters on Claude Platform (the Claude API), where Access Transparency keeps no record for data in customer-owned storage.

*Reading the surrounding activity.* Actions by the organization itself are a separate category that Access Transparency doesn't record. A developer's API call, an administrator's action or the analyst's own Compliance API read is covered by the standard Activity Feed event types, so those are the types to consult when tracing a colleague's work.